# Email thread: which notices affect a team using the Claude API and Amazon Bedrock?

**From Priya, April 15, 2026.** We run Claude Haiku 3.5 on Amazon Bedrock and Claude Sonnet 4 on the Claude API. What is breaking, and when?

**From Tomás.** Your Haiku job is the calmer case. Claude Haiku 3.5 (`claude-3-5-haiku-20241022`) was retired on February 19, 2026, and requests on the Claude API started returning an error. It remained available on Amazon Bedrock and Google Cloud. Anthropic recommended Claude Haiku 4.5 as the upgrade.

Claude Sonnet 4 has two deadlines:

1. **April 30, 2026.** A March 30 notice said that after this date the `context-1m-2025-08-07` beta header, which enabled the 1M token context window, would have no effect on Claude Sonnet 4 or Claude Sonnet 4.5. Requests over the standard 200k tokens would return an error. Claude Sonnet 4.6 and Claude Opus 4.6 supported the full 1M window at standard pricing with no beta header.
2. **June 15, 2026.** Yesterday Anthropic deprecated `claude-sonnet-4-20250514` and `claude-opus-4-20250514`, with retirement on the Claude API set for this date. The recommendations were Claude Sonnet 4.6 for Sonnet 4 and Claude Opus 4.8 for Opus 4.

Claude Sonnet 4.6 satisfies both notices.

**From Priya.** Could our Claude API request code be reused on Bedrock?

**From Tomás.** The April 7, 2026 announcement points that way. The Claude in Amazon Bedrock (`bedrock-mantle`) endpoint at `/anthropic/v1/messages` used the first-party request shape for the Messages API, on AWS-managed infrastructure with zero operator access. It launched as a research preview in `us-east-1`, and access went through an Anthropic account executive.